**If I delete the EFS CloudFormation stack, that wipes the bucket and all the data, correct?**

It doesn't. Deleting the Enterprise Frontier Safeguards (EFS) storage stack is how you end Anthropic's access, but the storage survives. The S3 bucket, its bucket policy, its lifecycle rules and the KMS key all remain in your AWS account, and retained data is still there until you delete it yourself. Treat ending access and removing data as two separate jobs. Before you delete the stack, read Anthropic's "Stop using your bucket" guidance for EFS external storage, which is the step that comes first.